**Can I just talk to Claude out loud? I cook a lot and can't type with flour on my hands.**

Yes. Claude has a feature called voice mode, which lets you hold a complete spoken conversation. You say your prompt aloud and listen to Claude's reply, so there is no typing and no written answer to read. It suits moments like yours, when your hands are occupied but you can still think and talk.

Voice mode is in beta. It is included with the Free, Pro, Max, Team, and Enterprise plans on Claude Mobile (iOS and Android), Claude Desktop, and the web, and it works best from a phone.